# Troubleshooting: SSH hosts in Claude Desktop after the December 2026 releases

**Work on a remote host ended right after an administrator edited the allowlist.**
Check whether the host was taken out of the managed setting `sshHostAllowlist`. Claude Desktop v19.28495.1 (2026-12-15) extended the effect of removal: dropping a host also closes open connections to it and ends the work that was running there.

**Script files are now covered by the download setting.**
Look at `remoteFileDownloads`. In v19.28495.1 the value `all` was widened to include script files such as `.js`, `.ps1`, and `.bat`.

**A host runs an older Claude Code than expected.**
On third-party deployments, this can follow from `sshHostProgramsPreinstalled`. Version 19.39161.1 (2026-12-17) added a fallback: when an SSH host lacks the exact versions, Claude uses older copies from the folder that the administrator fills. The fallback has limits:

| Program | Older copies that Claude uses |
| - | - |
| Claude Code | Up to ten versions older, but not older than 2.1.347 |
| SSH helper | From the December 15, 2026 release or later |

**Users see warnings about older servers and SSH methods.**
These warnings were new in December 2026, and v19.39161.1 extended `disableConfigDeprecationWarnings` so that it hides them too.

**A warning appears although `disableConfigDeprecationWarnings` hides them.**
One message is exempt. A final reminder still shows in the 24 hours before Claude may stop supporting the older servers and SSH methods.